**The namespace for a cma-sandboxes release**

The `cma-sandboxes` Helm chart in anthropics/anthropic-cli installs into a Kubernetes namespace that it does not create. The operator makes the namespace beforehand and gives it this label:

```
pod-security.kubernetes.io/enforce=restricted
```

One release of the chart fills that namespace with the sandboxes of one environment. The chart's install command passes the namespace with `--namespace cma`.